Last Tuesday's marketing plan landed in today's report. Mei, a growth engineer, had written a script that grabbed any Markdown file from Claude's internal plan directory, `~/.claude/plans`, after each planning run of her Claude Agent SDK (Python) agent.

The `extract_plan_from_claude_dir` helper in the Claude Cookbook chief of staff notebook (September 2025) avoids stale results. It sorts the `*.md` files by modification time and reads only the newest. It returns `(None, None)` when the directory is missing, when no plan files exist, or when the newest file is older than `max_age_seconds`, which defaults to 300 seconds (5 minutes). Its file-selection steps look like this:

```python
import glob as glob_module
import os
from datetime import datetime

def extract_plan_from_claude_dir(max_age_seconds=300, min_fallback_length=500):
    claude_plans_dir = os.path.expanduser("~/.claude/plans")
    if not os.path.exists(claude_plans_dir):
        return None, None
    plan_files = sorted(
        glob_module.glob(os.path.join(claude_plans_dir, "*.md")),
        key=os.path.getmtime,
        reverse=True,
    )
    if not plan_files:
        return None, None
    most_recent = plan_files[0]
    file_age = datetime.now().timestamp() - os.path.getmtime(most_recent)
    if file_age > max_age_seconds:
        return None, None
    # The helper then reads most_recent and extracts the plan from it.
```